**Lots of our customers never ask a question. They write things like "I've been waiting for my package for over two weeks now." How do I get my `claude-haiku-5-5` ticket classifier to route those?**

That is an implicit request: the customer expresses a need indirectly, and your example might really be a request for order status. Such tickets are a known edge case for routing on the Claude API.

Put some real customer messages of this kind in the classification prompt, each paired with its underlying intent. The package complaint, for example, would appear alongside the intent of checking order status.

For particularly nuanced intents, go one step further and state in the prompt what sets each intent apart. With the distinction spelled out, Claude can apply it to other tickets beyond the ones you showed.